A backend developer remembers trying a browser-based way to run Claude Code some months back. She searches for it under the name she recalls, Claude Code on the web, and wonders whether it is still an early experiment or something her team can now treat as a released product.

The feature has a new name and a new status. Anthropic announced in the Claude changelog that Claude Code cloud sessions, formerly Claude Code on the web, became generally available after their research preview. The two names refer to the same product, so anything she learned about Claude Code on the web belongs under Claude Code cloud sessions. The preview stage has ended, and she can open claude.ai/code to start a session.